**Why an image path can get a plugin held**

A plugin can be held for a reviewer by the Claude plugin directory simply because the path of a bundled image or font is written in backticks or inside a code block. The same hold applies when a command, hook, or script refers to such a file. An author who wants a picture from the plugin folder to appear in the README should embed it with Markdown image syntax, as in `![Diagram](diagram.png)`.